Leila leads engineering at a small real estate firm with three web projects: a new TypeScript app, an older bundled React app, and a plain HTML page with no build step. She wants to know which setup fits each one for embedding Zoom calls.

The Meeting SDK web reference in the Zoom plugin for Claude lists three implementation approaches for the Zoom Meeting SDK for Web. Component View means embeddable UI components, and Client View means the full-page Zoom experience.

| Approach | Technology | Port | View | Best for |
|---|---|---|---|---|
| Components | React + TypeScript + Vite | 3000 | Component | Modern, flexible integration |
| Local | React + Webpack + NPM | 9999 | Client | Traditional npm-based setup |
| CDN | Vanilla JS + CDN | 9999 | Client | Simple, no build tools |

Leila matches the new app to Components, the older app to Local, and the plain page to CDN. Only Components uses port 3000 and Component View.